When a catering manager taps "go ahead" in a menu-costing app, the Java back end posts those words to the agent as an ordinary chat message, hoping that releases the tool call that is on hold.

A paused call in Claude Managed Agents is waiting for a specific reply: a tool confirmation event that names the call and carries a verdict. In the Anthropic Java SDK it is built with `BetaManagedAgentsUserToolConfirmationEventParams` and sent like any other session event:

```java
client.beta().sessions().events().send(session.id(), EventSendParams.builder()
    .addEvent(BetaManagedAgentsUserToolConfirmationEventParams.builder()
        .toolUseId(call.id())
        .result(BetaManagedAgentsUserToolConfirmationEventParams.Result.ALLOW)
        .build())
    .build());
```

Here `call` is the tool-use event read from the stream, for instance `event.asAgentToolUse()`, and its `id()` supplies `toolUseId`. If the manager declines, send `BetaManagedAgentsUserToolConfirmationEventParams.Result.DENY` instead. Calls pause under `always_ask`, or under `auto` with no determination.